The Usage and Cost Analytics API reports token usage and cost, and a program can call it for a Claude Console organization with a Console Admin API key, the organization-owned secret for management and reporting. The same key also calls a similarly named API, the Usage and Cost API, which reports usage and cost. That second one is marked legacy.